Sana, an IT administrator, limits which models her developers may choose in Claude Code. One of them added the company's gateway model as an extra menu entry, but it never shows up, and launching with `--model` is refused.

Her allowlist, `availableModels`, also governs the entry created by `ANTHROPIC_CUSTOM_MODEL_OPTION`. Unless the custom ID is on it, Claude Code filters the entry out of the `/model` picker and rejects a `--model` selection, as it would for any excluded model. Sana fixes this by adding the ID to `availableModels`.

A side effect needs her attention. An ID with a family name inside it, such as `my-gateway/claude-opus-5-5`, is treated as a specific entry for that family and disables the family's wildcard. She therefore also has to list each version of that family that should stay selectable.